A contractor's export of Claude add-on usage for a large manufacturer always stops at exactly 100 rows, although the company expects many more.

One hundred is the default page size on the Claude API's Get Plugin Usage endpoint, `GET /v1/organizations/analytics/plugins`, in the beta organization analytics API. The `limit` parameter sets results per page from 1 to 1000. To read beyond the first page, take the `next_page` value from the response and send it as `page`:

```
GET /v1/organizations/analytics/plugins?date=2026-02-17&limit=1000
GET /v1/organizations/analytics/plugins?date=2026-02-17&limit=1000&page={next_page}
```

The `page` value is an opaque cursor and not a page number, so the export should pass back the value from the previous response unchanged.